**Checked our manifest and we're somehow on `anthropic` 1.x already. Does that mean the Python SDK upgrade from 0.x is done?**

One part of it is. With the project already on 1.x of the Anthropic Python SDK, there is no dependency bump to make, so leave that step out. What remains is a call-site cleanup: going through the code for anything still written against 0.x.

Search for removed surface such as `completions.create`, `LegacyAPIResponse` and `max_tokens_to_sample`. Look at `import httpx` lines and at mocking or tracing tools that patch `httpx`, because 1.x runs on the fork `httpx2`. With 1.x installed, `pyright` or `mypy` flags nearly all of the required edits, which gives you a second list to compare against your search results.